Background and Scope and Methodology are two sections of the internal-investigation skill's memo template, in Anthropic's employment-legal plugin (claude-for-legal repository). Background and Scope states the triggering event, each logged issue as a numbered allegation, anything explicitly out of scope and why, the dates of the alleged conduct and the dates the investigation ran. Methodology lists interviews conducted (witness, role, date, notes), the document categories reviewed with volume and date range, other sources such as policies and HR records, and limitations such as sources requested but not obtained.